**Q: What do employees actually spend more time on once AI agents are deployed?**

According to the 2026 State of AI Agents Report on claude.com, learning new skills topped the list: 70% of respondents said their employees spent more time on it since deploying AI agents. Strategic or creative work followed at 66%, and relationship building with clients or colleagues at 60%. The same question also found that 56% of respondents reported employees spending more time on routine or repetitive tasks. The report summarizes the overall trend as agents increasing employees' focus on strategic work, relationship building and skill development rather than routine execution.